**Attaching our own encryption key fails with a message about data retention**

*I'm trying to attach our own key to a Claude Platform workspace and get "CMEK keys can only be attached to workspaces in this organization that have inference data retention enabled." Is something wrong with the key?*

That message is about the workspace's retention setting. It means your organization uses legacy zero data retention (Legacy ZDR), and a customer-managed encryption key (CMEK) can only go on a workspace that retains data. Switch the workspace to **Standard data retention** first, and attach the key after that. The order matters here: as long as the workspace doesn't retain data, Claude Platform refuses the attachment with this same error.